**Why a Claude API prompt keeps growing while a summary is pending**

When a conversation's summary is written by a separate request, the chat does not stop for it, and each turn sent in the meantime carries every earlier message. The largest prompt therefore ends up bigger than if the summary had been written inside the request that crossed a token threshold. A Claude Cookbook demo published November 2, 2026 recorded peaks of 95,881 tokens without compaction, 55,674 with threshold compaction, and 69,755 with the separate request. That larger peak is the cost of background compaction, which uses the beta on-demand mode.